For tool use, the beta header requirement ended on May 30, 2024. Anthropic announced on that date that tool use was out of beta, and the announcement applied to three platforms: the Claude API, Amazon Bedrock, and Vertex AI. The two changes came in one release, so the feature's exit from beta and the removal of its header requirement share a single date.